**Light and its connector for Claude**

Light is a finance platform. Its listing in the Claude marketplace describes it as "the finance platform for your company's spend, bills, cards, and accounting." The same listing offers a connector, which is the link that lets Claude work with data held in Light, under the tagline "Work with your Light finance data in Claude."

The connector's reach is defined by the person using it. Claude works with Light data on the user's behalf, and the listing states that this work is "scoped to your account and your permissions." The user's account and the permissions attached to it therefore set the bounds for every request made through the connector.

Two of the areas that Light covers, bills and accounting, show what the connector makes possible once it is connected.

*Bills.* A user can ask Claude to search bills, to search vendors and to manage payables, meaning the amounts a company owes. Among the connector's listed tools, `search_bills` and `get_bill_details` carry bills in their names.

*Accounting.* A user can ask Claude to search the chart of accounts, which is the organized list of accounts in a company's books, and to search tax codes. The tool list includes `search_accounts`. A user can also ask Claude both to run and to edit financial reports, and the listing specifies that these reports are scoped to the user's company.

The listing thus attaches scope at two points. The connector as a whole is scoped to the user's account and permissions, and financial reports are scoped to the user's company.